An assistant that hunts through a company knowledge base, queries the web in depth and calls tools over many rounds is doing exploratory work. For Claude Opus 4.7 the recommended level for it is `xhigh`, and the token count will be meaningfully above that of `high`. Where quality and token efficiency must be weighed evenly, `high` is often the best choice, and an ordinary workflow with costs to trim fits `medium`. These levels belong to the effort parameter, `output_config.effort` in the Messages API.